Which credential pulls activity records depends on how the organization uses Claude. On Claude Models on Google Cloud (Anthropic managed), requests carry Google Cloud credentials. On Claude Platform on AWS, they carry AWS credentials for a principal allowed the `ListComplianceActivities` IAM action. A standalone Claude Console organization on the Claude API presents a Console Admin API key, while a Claude Enterprise organization presents a Compliance Access Key. All four routes lead to the Activity Feed of the Compliance API.